A demand generation marketer has a column of company websites from a gated download form, many belonging to companies her team has never dealt with. She needs each one's size, revenue and tech stack, and she needs it to be the right company.

For new domains, List Mode in the Common Room plugin's prospect skill has Claude query `ProspectorCompany`, the object type for companies not yet in Common Room. The filter is `groupWebsite` `eq` the domain, an exact match, because `like` returns unrelated companies. The query requests these fields:

- `description`
- `employees`
- `revenueRange`
- `subIndustry`
- `technologies`
- `location`
- `primaryWebsite`

The exact match keeps unrelated companies out of her results, and `primaryWebsite` is what Claude uses to tie each result back to a row in her list.